"Can I put a color filter and an overlay on each speaker's picture?" asks Tomás, who builds Windows software for virtual stage shows and already has his own OpenGL engine. Letting the Zoom SDK draw the video rules this out, since that route gives no access to raw frames. The Meeting SDK (Windows) skill of the Zoom plugin, found in Anthropic's knowledge-work-plugins repository, says the Self-Rendered approach fits a developer who must apply effects or filters, is building a custom rendering engine, or needs full pixel control. It uses `IZoomSDKRenderer` with raw data. With Custom UI mode on (`ENABLE_CUSTOMIZED_UI_FLAG`), Tomás calls `createRenderer()` for a participant, binds it with `IZoomSDKRenderer::subscribe(userId)`, and receives frames in `IZoomSDKRendererDelegate::onRawDataFrameReceived(YUVRawDataI420*)`. Frames flow only after `StartRawRecording()`. He must also convert YUV420 to RGB or BGRA for display, manage buffers and timing, and expect higher CPU use without GPU acceleration.